Among the plugins offered in the Claude marketplace, DeepSource Corp is credited as the maker of one that reviews code. Anyone looking for it can go to the address claude.com/marketplace/plugins/autofix-bot, which is the listing page for that plugin. Its name is Autofix Bot, and the page carries the line "Made by DeepSource Corp" next to a link for viewing the plugin source.